**The NAIC connector in the reserve review workflow**

The NAIC connector in Claude Academy's reserve review workflow is a custom remote MCP server that belongs to the user's organization and is hosted by its own team. Through this connector, Claude pulls the organization's prior filings and the latest state bulletins. The workflow assumes that the organization already runs such an NAIC data source. In the example prompt, the user asks Claude to "Pull the FY24 filing and any new bulletins from NAIC."